A platform engineer is about to move a market-monitoring agent into production. For each outside service it calls, he notes how it logs in, and he is used to storing one long-lasting secret string per vendor. He asks what the financial data connection will require.

viaNexus vAST, a financial data server listed in the Claude marketplace, does not rely on a static API key, meaning a fixed credential that stays the same over time. Its machine authentication is built on OAuth 2.0 (PKCE) with signed software statements. In place of static keys, it uses tokens that are short-lived, so they expire, and scoped, so each is limited in what it permits. viaNexus calls this feature "Fintech-Grade Machine Auth" and says it eliminates credential leaks in production AI workflows. That outcome is viaNexus's claim about its own design.